Novelists upload full manuscripts to a continuity checker and ask short questions about them. The tool shows each author a "text processed" figure, and after the developer added prompt caching the figure dropped to a few dozen tokens per question.

The figure came from the Claude API's `input_tokens` field, which does not cover all input. It counts only the tokens that appear after the last cache breakpoint, the point where the cached part of the prompt ends. The full amount is a sum of three fields:

```text
total_input_tokens = cache_read_input_tokens + cache_creation_input_tokens + input_tokens
```

With a 200k-token manuscript in the cache and a 50-token question, the response reports `input_tokens: 50`, while total input is 200,050 tokens. The checker should display the sum.